PHP and Rust are the two Claude SDKs that can't stream through a tool runner, and their reasons differ. The PHP SDK includes the tool runner, the beta helper that runs tools and manages the conversation automatically, but streaming is not currently available with it. The Rust SDK doesn't have a tool runner in any form, so Rust programs use the manual loop, in which your own code handles tool calls, tool results and conversation management.